Two to four follow-up directions, each one something the run can actually deliver, come after the Executive Summary in Claude's chat message once an alternative-investments brief is written. The count drops lower, possibly to none, when no platform read returned any positions. The summary opens the message, while the position table and the flags are left in the brief's file and not repeated in chat. This ordering is prescribed by the alts-brief skill in Anthropic's Claude for Financial Advisors plugin.